`permission_policy` on a custom tool, along with a toolset's `default_config` and `configs`, must appear again in every tools array sent to `sessions.update()` in Claude Managed Agents (beta). The `tools` and `mcp_servers` arrays are full replacements for what the session had. Leaving those settings out has concrete effects: the policy reverts to `always_allow`, and the web tools come back on. A Python toolset entry that retains its settings looks like this:

```python
{
    "type": "agent_toolset_20260401",
    "default_config": {"permission_policy": {"type": "auto"}},
    "configs": [
        {"name": "web_fetch", "enabled": False},
        {"name": "web_search", "enabled": False},
    ],
}
```